**Removing a file through the Claude API**

A file is removed through the Claude API by sending the `DELETE` method to a path that names the file by its ID.

```http
DELETE /v1/files/{file_id}
```

Sending `GET` to this same path retrieves the file's metadata instead, so the HTTP method decides which action happens. In the beta Files API, the removal request is the operation named Delete File.